`GET /v1/compliance/apps/sessions/remote/{session_id}/messages` reads the transcript of a remote (cloud) session in the Claude Compliance API. It returns 404 `not_found_error` with the message `Remote session not found.` in three cases:

- The `cse_...` ID does not exist, or the session has been deleted.
- The session belongs to an organization that the key cannot read.
- The session's `status` is still `pending`, so no transcript exists until the session starts.